To see the raw JSON that the Claude API sent for one response property, a Java developer takes the property's name and calls the method that has `_` in front of it. The Anthropic Java SDK answers with a `com.anthropic.core.JsonField`, a wrapper around that raw value. Applied to a `Message` and its `id`, the naming rule produces `_id()`. The request below uses an existing `client` and `params`:

```java
import com.anthropic.core.JsonField;
import com.anthropic.models.messages.Message;

Message message = client.messages().create(params);
JsonField<String> rawId = message._id();
```